Tie-breaking in a measured latency search applies when the test chosen in advance for a difference in seconds can't separate configurations. The search weighs many latency changes to a Claude API workload on an eval, with the baseline as the point of comparison. Among tied configurations, higher quality decides first. Lower cost decides next. Fewer changes from the baseline is the last criterion. The order is written down before the first comparison.